A travel booking agent on the Claude API quotes a hotel, asks the traveler whether to book, and ends its turn while a flight search is still running. The developer's loop treats any new `user` message after such a question as consent to charge the card.

That rule fails with async tools, whose results can arrive long after the call. After Claude ends its turn, the application can send a `user` message that contains only late results, such as the finished flight search. The traveler didn't write that message, so it must not count as approval of a risky call in Claude's next response.

The booking function should refuse the charge until the application's own records show that the traveler approved it. Those records should be filled from the traveler directly, not from the presence of a `user` message or anything Claude sends.